**Retiring one tool name and introducing another**

When a running Claude conversation must see a revised tool and earlier thinking has to stay valid (preserved thinking, on Opus 5.5 and later among others), the revision can arrive as a different tool. A `get_order` tool, for example, is redeclared as `get_order_v2` with `defer_loading: true`. A `tool_addition` announces `get_order_v2`, and a `tool_removal` withdraws `get_order`; both come from the beta `mid-conversation-tool-changes-2026-07-01`. The approach is strictly append-only but is not the first choice. Without `inline-tools-2026-09-15`, the recommended and simpler answer is to freeze the original text and keep replaying it.